A pet adoption site checks listing descriptions with one tool and listing photos with another. The tools never share results, so staff open each listing manually whenever they need to judge the picture and the words as a single post.

Claude's multimodal capabilities fit this situation. Multimodal means working with more than one type of media, and Claude can analyze and interpret content across both text and images. That makes it a versatile tool for comprehensive content moderation in environments where different media types need to be evaluated together, as a listing's photo and description do.

Needing multimodal support is one of the indicators for choosing Claude over a traditional machine learning or rules-based approach. The site's developer should begin by assembling sample listings that should be flagged and ones that should not, with edge cases among them, and then define moderation categories from that review.